Is it worth an afternoon of engineering to postpone two configuration changes? A developer whose auction-lot description agent raises effort and adds a tool mid-run on Claude Sonnet 5 wants a dollar figure first.

Such changes break the prompt cache, so cached tokens are written again. Anthropic's August 24, 2026 triage-agent test on Claude Sonnet 5 (5-minute cache, five sessions per arm) found $0.23 USD per session in re-writes for mid-session changes. That arm cost $0.20 USD more than making the changes on the first request after compaction, the step that summarizes earlier turns, with a 95% confidence interval of $0.11 USD to $0.29 USD.

The mid-session average includes one cheap $0.82 USD session, in which Claude Sonnet 5 mis-called the search tool after compaction and got empty results. Without it, the arm averages $0.98 USD per session.